**Can I switch a session to another model, or add a skill, halfway through?**

No. Once a Claude Managed Agents (beta) session exists, the only agent-configuration fields that can change are `tools` and `mcp_servers`. To run with a `model`, `system` prompt, or `skills` list that differs from the agent's stored values, set it at creation with `agent_with_overrides`, the form that replaces parts of the configuration for one session. In Python:

```python
session = client.beta.sessions.create(
    agent={
        "type": "agent_with_overrides",
        "id": agent.id,
        "model": "claude-opus-5-6",
        "system": None,
    },
    environment_id=environment_id,
)
```

Here the session uses `claude-opus-5-6` and runs with the system prompt cleared. Wanting a different model or skill set later means creating another session.